A bookkeeper reviewing Anthropic's Small Business plugin for her clients notices that its setup instructions single out QuickBooks and HubSpot. She wonders whether the plugin is steering owners toward those two products.

It is not meant to. The plugin lives in the GitHub repository anthropics/knowledge-work-plugins, and its onboarding skill, smb-onboard, has an onboard checklist with connector-specific setup notes. A connector is a link to an outside tool, and a recipe is the first real run that proves the setup is useful. The checklist describes the notes this way: "These are technical steps one connector needs before its recipe can run. They are not preferences."

The QuickBooks note covers filling in a missing business profile before `cash-flow-snapshot` runs. The HubSpot note covers checking that the portal has contacts before `lead-triage` runs. The plugin's rule is to ask which tool the owner already uses and connect that one.